A link to megascenes.com and instructions for producing finished top-down room plans are packaged together in one Claude marketplace plugin. The link is provided by the connector Interior Design AI Megascenes, and the instructions come in the skill `room-plan-composition-megascenes`. Both pieces are included in the plugin named Interior Design AI.